To work out which database server to suggest, the claude-code-setup plugin's claude-automation-recommender skill looks for particular names in a codebase. A `convex.json` file, a `convex/` directory or a `convex` dependency, any one of them, indicates Convex MCP. Seeing `pg` or `postgres` indicates PostgreSQL MCP, meant for direct PostgreSQL access. The package `@supabase/supabase-js` indicates Supabase MCP. Each is an MCP (Model Context Protocol) server that connects Claude to the matching database or backend.